# Decision guide: which Claude Code telemetry variable answers your question?

Once Claude Code exports OpenTelemetry data, the question to be answered determines which environment variable, if any, needs changing.

**"Which account or session produced this?"** Change nothing. Metric and event attributes carry the account UUID and the session ID by default. A dashboard that has no use for them can drop either one, with `OTEL_METRICS_INCLUDE_ACCOUNT_UUID=false` or `OTEL_METRICS_INCLUDE_SESSION_ID=false`.

**"Which repository was this session in?"** Set `OTEL_METRICS_INCLUDE_REPOSITORY=true`. Metrics and events then receive `vcs.*` attributes identifying the session's repository, which are otherwise excluded. The minimum version is Claude Code v2.1.269.

**"Which machine did it run on?"** Set `OTEL_RESOURCE_INCLUDE_HOST=1` on Claude Code v2.1.326 or later. The machine's name appears as `host.name` and its ID as `host.id` in the resource attributes; neither is added by default. This variable counts only in the shell, user settings, or managed settings, and a value in project or local settings is ignored.

**"What did the user type?"** Set `OTEL_LOG_USER_PROMPTS=1`. Until then, prompt text in traces and logs is redacted. It too must come from the shell, user settings, or managed settings; project and local settings are honored only for off values.

The enabling values differ. The repository switch takes `true`, while the host and prompt switches take `1`. On macOS, Linux, or WSL, a shell session that adds repository and machine identity and omits the session ID looks like this:

```bash
export OTEL_METRICS_INCLUDE_REPOSITORY="true"
export OTEL_RESOURCE_INCLUDE_HOST="1"
export OTEL_METRICS_INCLUDE_SESSION_ID="false"
claude
```